Nothing but your own deletion is stated to remove the transcript of a Claude Managed Agents session: sessions are stateful resources, and transcripts are kept until you delete them. This holds for sessions in which the agent keeps working during tool calls. Apart from self-hosted Managed Agents under Legacy ZDR, eligibility for zero data retention (ZDR) doesn't extend to the feature behind those sessions, which is async tools (beta).